When someone wants to write a description, apply a tag, attach a glossary term or change ownership in DataHub, the request is a matter of adding or updating metadata. The same holds for deprecation, domains, data products, structured properties and documents. In the DataHub Skills plugin, available from the Claude marketplace, the skill intended for these requests is `datahub-enrich`.